# Three scenarios and the TypeScript Agent SDK call that fits each

Each scenario below involves a running session, reached through the `Query` object that `query()` from `@anthropic-ai/claude-agent-sdk` returns.

**An edit follows trimmed context.** The application removed an old `Read` result from the conversation, and Claude is about to edit the same file. To prevent the Edit from failing with `File has not been read yet`, call `seedReadState(path, mtime)`, which marks the file as already read. The `mtime` argument is the file's modification time at that earlier read. The method needs TypeScript SDK v0.2.83 or later.

**One stretch of work should use another model.** In streaming input mode, set the model and clear it afterward:

```typescript
const q = query({ prompt: messageStream });
await q.applyFlagSettings({ model: "claude-opus-4-6" });
// ...
await q.applyFlagSettings({ model: null });
```

The first call overrides the model for the rest of the session, and the second resets it to Claude Code's default model.

**A user asks for ultracode.** The call depends on the effort level wanted, and both forms use `applyFlagSettings()` in streaming input mode:

```typescript
// Ultracode with xhigh effort
await q.applyFlagSettings({ ultracode: true, effortLevel: "xhigh" });

// Ultracode at the current effort level
await q.applyFlagSettings({ ultracode: true });
```

The first form gives the same result as `effortLevel: "ultracode"`, a value that the method accepts but its TypeScript type omits. That value requires Claude Code v2.1.203 or later and isn't valid for `effortLevel` in a settings file. The second form behaved differently before v2.1.284, when the `ultracode` key alone also set effort to `xhigh`.